**I already have an `mcp_toolset` entry with `default_config` and `configs` in `tools`. Can I reuse it to enable the server later in the chat instead?**

Yes, it is the same object, `default_config` and `configs` included. In the Claude Messages API beta for adding an MCP connector server mid-conversation, you place it as the `definition` of a `tool_definition`, inside a `tool_addition` block in a system message:

```json
{
  "role": "system",
  "content": [
    {
      "type": "tool_addition",
      "tool": {
        "type": "tool_definition",
        "definition": { "type": "mcp_toolset", "mcp_server_name": "calendar" }
      }
    }
  ]
}
```

The server's tools are offered from that message's position onward. Send `inline-tools-2026-09-15` along with one of `mcp-client-2026-09-15` or `mcp-client-2026-11-21`, and keep the connection details in `mcp_servers`.